**Q: I built a Claude Tag bundle with three connectors and assumed it was live everywhere, but Claude can't use any of them. What did I miss?**

A new bundle (a named set of connectors and other access) applies nowhere until you give it a place. On the bundle's page, under **Where it applies**, turn on the **Slack** row's switch to cover every workspace and channel, or a workspace row's switch to cover that workspace. For a single channel, click **Add place**, choose it under **Where**, and click **Add**. Finish with **Save changes**.

You can also start from the other end. Open the workspace's or channel's page from the **Channels** tab, click **Add** under **Claude's access**, and select **Bundle** to attach an existing bundle.